A hotel is renovating its meeting floor. The systems administrator must look up one boardroom's phone record, change it, and take a second room out of the phone account because it is becoming storage space.

The Zoom Phone API handles a single Zoom Room at `/phone/rooms/{roomId}`, where `{roomId}` identifies the room. Three methods work on that path:

```
GET    /phone/rooms/{roomId}
PATCH  /phone/rooms/{roomId}
DELETE /phone/rooms/{roomId}
```

For the lookup, GET (`getZoomRoom`) gets a Zoom Room under a Zoom Phone license. For the change, PATCH (`updateZoomRoom`) updates a Zoom Room under that license. For the retired room, DELETE (`RemoveZoomRoom`) removes the Zoom Room from a Zoom Phone account. That last operation ID starts with a capital R, unlike the other two. The Zoom plugin's rest-api skill in anthropics/knowledge-work-plugins lists them with the base URL `https://api.zoom.us/v2`.